While reading the setup instructions for installing Anthropic's coding CLI in a container, a technical writer named Sofia thinks of a helpful tip and wants to know which file it belongs in. The instructions she read are in `src/claude-code/README.md` in the GitHub repository anthropics/devcontainer-features. That file documents the `claude-code` Dev Container Feature, a component listed in `devcontainer.json` that installs the Claude Code CLI globally. The README is a generated file. A note at its end states that it was auto-generated from `devcontainer-feature.json`, found at `src/claude-code/devcontainer-feature.json`, and the note continues: "Add additional notes to a `NOTES.md`." Sofia's tip is an additional note of that kind, so the place to write it is a `NOTES.md` file.